Noor is writing an internal command-line tool that lets her team edit the rules governing keyless Claude API access. Her first draft prints "permission denied" for every HTTP 403, and a reviewer asks her to tell the failures apart.

Her tool calls the Claude API's beta Update Federation Rule endpoint, `POST /v1/organizations/federation_rules/{federation_rule_id}`, which partially updates a federation rule, the binding between an external OIDC identity and Anthropic. The call needs an `org:admin` OAuth token. Like any method, it can return the general HTTP errors. It also has one specific error code, `sandbox_egress_restricted`, which comes with HTTP status 403. The code is the value of `error.details.error_code` in the response body, so the status alone does not reveal it. Noor parses the body of each failed response, reads `error.details.error_code`, and reports `sandbox_egress_restricted` by name, while other failures go to her general error handling.